**Q: Am I right that Anthropic's clinical-trial-protocol skill lets a participant withdraw consent only partly, and that it treats every death as a serious adverse event?**

Both points are right. The skill in the anthropics/healthcare GitHub repository distinguishes partial withdrawal of consent, where the participant withdraws from the intervention but continues follow-up visits, from complete withdrawal, where no further data are collected. The protocol should clarify, per the informed consent, whether previously collected data may be used. When a participant dies, the date and cause are documented, using a death certificate or medical records if possible, and all deaths are reported as serious adverse events (SAEs). These provisions belong to protocol Section 7.2, Participant Discontinuation/Withdrawal from the Study.